# Code review: a TypeScript migration script for the email-agent demo

A contributor working on the email-agent demo in the anthropics/claude-agent-sdk-demos repository submitted this TypeScript file to apply the IMAP UID migration programmatically:

```typescript
import { Database } from "bun:sqlite";
import { readFileSync } from "fs";

const db = new Database("database/emails.db");
const migration = readFileSync("database/migrations/add-imap-uid.sql", "utf-8");
db.exec(migration);
console.log("Migration complete!");
```

**Imports.** `Database` comes from `"bun:sqlite"` and `readFileSync` comes from `"fs"`. These are the two imports that the demo's programmatic approach uses. Approved.

**Database path.** The script opens `database/emails.db`. That is the SQLite file where the demo stores its emails and the file that migrations are applied to, so the target is right.

**Migration path.** The SQL is read from `database/migrations`, the directory that holds the SQL migration files for evolving the email schema. Passing `"utf-8"` to `readFileSync` returns the file as text, which `db.exec(migration)` then runs. Reading the file keeps the SQL in the migrations directory rather than copied into the script.

**One correction to the pull request description.** It says that every email will have an IMAP server UID once the script finishes. That is inaccurate. The migration gives the `emails` table an `imap_uid` column, but rows that already existed hold `NULL` in it. UIDs are filled in for new emails that are synced after the migration. Please reword the description, and make sure any code that reads `imap_uid` allows for `NULL` on older emails.